To finish eval runs quickly, the developer of an invoice-extraction service that calls Claude habitually pushes the runner's concurrency (the number of cases in flight at once) as high as it will go. Now the goal has changed: customers find extraction slow, and she wants to time several configurations to find a faster one. Her first instinct is to reuse the same maxed-out setting.

Timed eval runs that measure a Claude app's latency call for a fixed concurrency instead of a maxed-out one. In these runs the seconds per task are the quantity being compared, so the conditions of measurement belong to the experiment. She picks one concurrency value before the first timed run, sets it in the runner, and uses that value for the baseline and for every candidate configuration in the hill-climb.